**The tie between an EFS bucket and an organization**

The organization tie binds a customer-owned storage bucket, which holds Sealed Safety Data for Enterprise Frontier Safeguards (EFS, in beta), to one Anthropic organization. It covers the bucket, its name, its KMS key, and its IAM roles. The tie forms when you select the bucket for a workspace in the Claude Console, or when the first Admin API attach request succeeds. Treat it as permanent, and confirm beforehand that your Console session, key, or token belongs to the organization whose workspaces will use the bucket.